# Markdown or JSON: two output modes for an MCP tool

A Model Context Protocol (MCP) tool may be called for text that a model reads or for data that a program processes. The Node/TypeScript MCP Server Implementation Guide (SDK v2), part of the mcp-builder skill in the anthropics/skills GitHub repository, recommends leaving that choice to the caller through a `response_format` argument. Markdown is the default, and JSON is the alternative.

| | Markdown mode (default) | JSON mode |
|---|---|---|
| Purpose | Readable text for the model | Complete data for programmatic use |
| Style | Headers and lists, human-readable dates, display names with IDs in parentheses, no verbose metadata | Consistent field names |
| What the result holds | Only the Markdown text | The data as `structuredContent`, plus its `JSON.stringify` as the text |

The last row follows from a rule that the guide attributes to the MCP spec. `structuredContent` is the part of a tool result that carries structured data, and when a result includes it, the spec says the result SHOULD also include the same data serialized as JSON in a text block. JSON mode meets this by sending the data twice, once structured and once as a string. Markdown mode leaves `structuredContent` out, so the rule does not come into play.

The modes also differ in how a paginated tool signals that results remain. In Markdown mode the guide advises closing the text with instructions for getting more, such as `More results: call again with offset=20.`

The guide declares the argument in a Zod input schema like this:

```typescript
response_format: z.enum(ResponseFormat).default(ResponseFormat.MARKDOWN)
  .describe("'markdown' for readable text, 'json' for structured data")
```